**Counting requests without double counting**

The operations manager of an insurance brokerage asks how many times staff prompted Claude in Outlook and Excel last month. An analyst counted every row in the trace store and got a figure far too high, because a single request leaves several rows.

The row to count is the `agent.query` span. Office agents export traces to a custom OpenTelemetry collector for Claude Enterprise organizations and direct provider deployments (Amazon Bedrock, Google Vertex AI or a gateway). Each user turn becomes a tree of spans, which are records of individual operations, and `agent.query` is the root. Exactly one is emitted per user turn, with SpanKind INTERNAL.

It carries session identity, document context and MCP server status, although the `mcp.*` attributes appear only for Claude account sign-ins. Calls to Claude appear below it as `agent.stream` children. Filtering on the span name `agent.query` gives the analyst one record per turn.